`token_lifetime_seconds` is a read-only Number on items of the `anthropic_federation_rules` data source in the Anthropic Terraform provider. It states the lifetime, in seconds, of access tokens minted via the federation rule. The actual lifetime is subject to a cap in seconds, where "this value" is the field itself:

```
max(60, min(this value, 2 × remaining assertion validity))
```

With a field value of 3600 and 300 seconds of assertion validity remaining, for example, the cap works out to 600 seconds.